Spend caps, the customer's own, are what stop a linked customer's usage at a set amount in Claude Platform OAuth linked billing (beta). The app owner's view in the Claude Console isn't meant for that job. Anthropic tells app owners not to use the **Requests**, **Tokens** and **Your spend** figures on the User profiles page to stop a customer's usage at an amount of the owner's choosing. Those figures refresh about once an hour, and a request can take a few hours to appear in them.